Access Transparency can be turned on by either of the two options in Enterprise Data Controls on Claude Platform. The first option is using a customer-managed key, held in the organization's own key management service. The second is turning off Anthropic Human Review. Both options concern Anthropic-managed storage, where Anthropic keeps encrypted copies of a workspace's prompts and responses. Either one can turn on Access Transparency; the two are not needed together.